**Q: How does a memory store get into a self-hosted Managed Agents container?**

The `docker-memory/` demo in Anthropic's claude-quickstarts repository (under `managed-agents/self-hosted-sandboxes`) shows this. It takes the plain Docker setup for Claude Managed Agents and adds a memory store. On the host, it runs the same `ant` CLI poller as the baseline `docker/` demo, `ant beta:worker poll`, which claims sessions from the self-hosted environment's work queue. The container side is different: each container runs `EnvironmentWorker` from the Python SDK. That worker downloads the session's memory store to `/mnt/memory/...`, syncs edits back, and then exits.